A logistics company's support bot reaches Claude through Converse on Amazon Bedrock (bedrock-runtime). Its customs lookup takes minutes, and the developer wants to acknowledge the call immediately and deliver the answer later while the chat continues.

The fitting feature is async tools on the Claude Messages API: a `tool_result` block with `status: "running"` first, then a final `tool_result` block. On Amazon Bedrock (bedrock-runtime) it works through InvokeModel only, so the bot has to move these requests off Converse. It also isn't available there in AWS GovCloud.

Should the company consider another platform, async tools are stable on the Claude API, Amazon Bedrock, Claude Platform on AWS, Claude Models on Google Cloud (both Anthropic managed and Google managed), and Microsoft Foundry. Supported models vary from one platform to the next.